**Case or `->value`: which one should I hand to `with()` in PHP?**

*I'm new to the Claude API PHP SDK and starting on v1. Some of our older code passes `AllowedCaller::DIRECT`, and some passes `AllowedCaller::DIRECT->value`. Is one of them wrong now?*

Neither is wrong. In v1, `with()` and setters such as `withAllowedCallers()` accept an enum case or the case's value, just as before, so both styles can stay.

The difference appears when you read the property afterward. v1 stores the case's value whichever form you passed, which matches the types that the properties already declare. Versions before v1 kept a case exactly as you supplied it. Older code that reads a property back and compares it with a case now gets false without an exception, so compare with `->value` there.